The `update` skill in Anthropic's productivity plugin (repository anthropics/knowledge-work-plugins) runs in two modes:

```bash
/productivity:update
/productivity:update --comprehensive
```

The first command is the default mode. It syncs tasks from external tools, triages stale items and checks memory for gaps. The second command performs everything in the default mode and adds a deep scan of chat, email, calendar and docs, which it uses to flag missed todos and suggest new memories.